Declan runs a two-person bike parts store and answers customer mail in Help Scout. This afternoon he wants help with one tricky ticket. Next month, when the spring rush begins, he would rather have every incoming message handled the same way without asking each time.

The Zapier for Customer Support plugin, listed in the Claude marketplace, supports both patterns. It works through Zapier and can be run once from a chat, which suits the single ticket today. It can also run as an automation for every new ticket, which suits the busy season. Its listed tasks include reading ticket history, looking up a ShipStation shipment, flagging urgent tickets and drafting replies for agent approval.